Developers who build on the Masjidbox API may need to look something up in its documentation while they work. A search of those docs is available from their editor through a Claude plugin, the one listed in the Claude marketplace as Masjidbox. It is the same plugin that finds a masjid (mosque) and reads its prayer times.